In the Claude Platform Plugins API, the stored-upload check is the step you take after an upload ends in doubt. It applies when the request failed with a `5xx` status, when the response was lost, or when the error might follow a retry of your own. Its job is to establish what the first attempt stored before you go on. The check has two forms: after Create a plugin you send the create again and read the response, and after Create a version you compare the plugin's versions with what existed before the upload.